`meeting.rtms_started` is the webhook event that a bot waits for in the Zoom plugin's RTMS (real-time media) pattern. According to the plugin's guide "Retrieve Meeting Details and Subscribe to Events", it carries `rtmsSessionID` and `meetingUUID`. The sample handler at `POST /webhooks/zoom` takes both values from `payload.object`, passes them to `connectToRTMS`, and answers with HTTP 200.

```javascript
app.post('/webhooks/zoom', (req, res) => {
  const { event, payload } = req.body;

  if (event === 'meeting.rtms_started') {
    const { rtmsSessionID, meetingUUID } = payload.object;
    connectToRTMS(rtmsSessionID, meetingUUID);
  }

  res.status(200).send();
});
```